# Briefing: what `root-cause-capa` receives from an NCR

In the claude-for-manufacturing plugin, `root-cause-capa` consumes the nonconformance report (NCR) that `ncr-writeup` emits under contract version 4. CAPA stands for corrective and preventive action. Three groups of fields describe whether the report may move on, what analysis the finding supports and what is known about its history.

**Approval.** Every NCR has an `approval_state`, required under rule 8 of the shared contract rules, with the value `draft`, `approved` or `rejected`. The fields `approved_by` and `approved_at` may be null, but both are required for the report to proceed down the chain.

**Subjectivity.** The `is_subjective` flag keeps an opinion labelled as one. When a finding reads "surface looks wrong," no measurable requirement has been cited, so the remark is captured as observed and flagged. A computed pattern check cannot be run against a subjective finding, which is why `root-cause-capa` has to see the flag before attempting one.

**History.** Two required fields answer two different questions. `prior_ncrs_found`, an integer, says whether the problem happened before. It counts prior NCRs on the same part, defect, process or supplier regardless of the `recurrence` value, and it excludes any NCR whose part label failed the dataset's NCR-to-work-order check. `recurrence` judges whether a fix held and has four values: `first_occurrence`, `recurrence_prior_capa_held`, `recurrence_prior_capa_failed` and `no_searchable_history`.

The first and last of those values are distinct on purpose. The contract points to `absent-is-not-zero.md` for the principle that silence reads as "no recurrence," and it calls that a much stronger claim than the evidence supports.